"Claude Duet safety, privacy, and security" is a post that Anthropic first published on October 23, 2026, when its proactive agent Claude Duet launched in research preview. Anthropic updated the post on December 10, 2026, by which time Claude Duet was out of research preview. The update covers features added since October, such as the ability to take control of Claude Duet's browser, and describes how approvals, sign-in and payments worked as of that date.